The settings `mail.host`, `mail.from` and `mail.recipients` give a self-hosted Claude Managed Agents server its SMTP server, its sender address and the addresses that get every risk detection alert. All three are required, and none has a default value. Once any `mail` setting other than the password is set, the server doesn't start unless all three are present. A settings file that contains only `mail.port`, for example, prevents startup. This block has the complete required set:

```yaml
mail:
  host: smtp.example.com
  from: cma-server@example.com
  recipients:
    - alerts@example.com
```